**My understanding is that Claude for Financial Advisors drafts the follow-ups and CRM updates, and the advisor signs off on them. Correct?**

Yes. In Anthropic's Claude for Financial Advisors, Claude drafts follow-ups, updates to the firm's CRM (customer relationship management system) and compliance checks, and the advisor then reviews and approves them. That review step matches one of the controls Anthropic lists for regulated firms: advisor approval on every action. Anthropic's on-demand webinar "Inside Claude for Financial Advisors" names this drafting process as one of the things viewers will learn about.